**What should replace Claude 1 in a project I'm reviving?**

*Dusting off a side project that has `claude-1.2` in one config file and `claude-1.0` in another. Claude 1 wasn't the Instant line, so I figured the successor would be an Opus model. Do the versions map to different replacements?*

They all map to one model, and it is a Haiku, not an Opus. Anthropic recommends `claude-haiku-4-5-20251001` (Claude Haiku 4.5) for every retired Claude 1 ID, namely `claude-1.0`, `claude-1.1`, `claude-1.2` and `claude-1.3`. Put that same ID in both of your config files. The old IDs have failed on the Claude API since their retirement on November 6, 2024. Test your application thoroughly on the replacement to measure how it performs on your tasks.